Samir oversees two shops, one large and one tiny. Each manager sent him an average spend per customer, and he added the two figures and divided by two to get a company-wide number.

The `/validate-data` skill in the data plugin of Anthropic's knowledge-work-plugins repository warns against this average of averages, because averaging pre-computed averages gives wrong results when group sizes differ. Its illustrative example has Group A with 100 users averaging $50 and Group B with 10 users averaging $200:

```
Wrong: ($50 + $200) / 2 = $125
Right: (100*$50 + 10*$200) / 110 = $63.64
```

The simple average gives 10 users the same weight as 100, while the weighted average counts each user once. The skill's rule is to always aggregate from raw data and never average pre-aggregated averages, so Samir should compute his figure from the underlying customer records.